A Skill author whose script needs a token has two acceptable places to keep it: an environment variable or a secure credential store. Pasting the token into the Agent Skill's own files is not acceptable, and the same rule holds for API keys and passwords. Enterprise reviewers look for these values before deploying any Skill, whether it came from a third party or an internal contributor. The review checklist calls this step "Verify no hardcoded credentials."